**How should I record a reply from a non-Claude model in the history so Claude's earlier thinking survives?**

Append it to the end of the existing history as an ordinary assistant message. It can hold `text` and `tool_use` content, and it must hold no `thinking` blocks. Leave everything before it exactly as it was. Under those conditions the Claude API's preserved-thinking prefix check, which verifies that the conversation ahead of each `thinking` block is unchanged, still accepts the earlier blocks, since nothing in front of them moved. Later reasoning is safe too: thinking that Claude Fable 5.1 produces after the outside model's turn stays valid. The guarantee ends if the handoff also alters earlier content, because that counts as a history edit.